An associate at a law firm advises a bank in the morning, a manufacturer after lunch and a telecom company in the evening. He uses the Regulatory Legal plugin for Claude for all three, and he wants a way to say which engagement he is working on at a given moment.

The plugin's `matter-workspace` skill manages matter workspaces and is meant for users who work across multiple clients or matters. It has five operations: create, list, switch, close and detach. He can create a workspace when a new engagement begins, list the ones that exist, and switch the active matter when he moves from the bank to the manufacturer. When an engagement ends, he can close it. He can also detach the active matter (practice-level).